**`google-auth-library` in the Anthropic TypeScript Vertex SDK**

`google-auth-library` is a dependency of the Anthropic TypeScript Vertex SDK, the package that provides Google Vertex support for TypeScript apps. Version 0.19.0 of the Vertex SDK, released on 2026-06-30, bumped that dependency to `^10.2.0`. The bump was the one feature in that release, which followed version 0.18.0 of 2026-06-18.